Every small session that Hana opens while fixing blog templates lands in the session list on her phone, and she has been disconnecting them one at a time. The Claude Desktop app can stop new sessions on her computer from connecting at all.

The sessions reach her phone through Remote Control, which links local and SSH Code sessions to her other signed-in devices. In **Settings > Code** or **Settings > Claude Code**, she changes the **Use Remote Control from your phone and other devices** dropdown to **Off** or **Only start new sessions**. If she has the **Connect new sessions to Remote Control** switch instead, she turns it off. If Desktop asks whether to connect new sessions, she selects **Keep off**. After that, sessions she starts in Desktop don't connect automatically, even when the `remoteControlAtStartup` setting says to.